**Someone emailed me a slide deck. How do I get Claude to look at it along with the conversation it came with?**

Open the deck in PowerPoint. Claude for Outlook reads `.docx` and `.xlsx` attachments inline, but a `.pptx` attachment follows a different path: you open it in PowerPoint with the email thread loaded as context, using the Work across M365 apps capability.

That capability means Claude for Outlook shares context with Claude for Excel, PowerPoint, and Word, so Claude can work across your open Office apps in a single conversation. The thread is available while you work on the slides, without copying text between apps.